Which channels, which workspaces, or all of Slack: an admin should settle that question before connecting a gateway, cloud role, or authorization server to Claude Tag. The answer matters because the connection follows the bundle it's placed in, and the places where that bundle applies are the places where Claude can use it. Channels with guests and Slack Connect channels have limits that still hold. This planning step is one of the prerequisites for federated agent access.